Route drivers for a vending-machine operator see a blank screen in their restocking assistant, and the server log shows HTTP 400 with no model output. The developer recently changed how the function catalog is loaded.

The assistant uses the tool search tool on the Claude API, where tools flagged `defer_loading: true` load only when Claude finds them. Two setup mistakes stop the API from processing the request at all, and both return a 400 `invalid_request_error`. The `message` field identifies which one happened.

When every tool is deferred:

```json
{
  "type": "invalid_request_error",
  "message": "At least one tool must have defer_loading=false. All tools cannot be deferred."
}
```

When a `tool_reference` names a tool missing from `tools`:

```json
{
  "type": "invalid_request_error",
  "message": "Tool reference 'unknown_tool' not found in available tools"
}
```

These objects appear under the response's `error` key. The first is fixed by leaving the search tool non-deferred, the second by supplying the full definition.